Beta headers on Claude Platform open access to experimental features and new model capabilities ahead of their inclusion in the standard API. One example is `managed-agents-2026-04-01`, which is required for dynamic workflows in Claude Managed Agents. Dynamic workflows is a beta feature that lets an agent write and start programs that run many agents and combine their results.